A golf course's Java tee-time app already has a `weatherService` object whose method returns JSON text. The developer hands that string straight back from the function Claude calls, and the types don't match.

In the Java SDK's tool runner, a beta helper that executes tools for Claude, the function must return a `BetaToolResultBlockParam.Content`. Plain text gets there through `BetaToolResultBlockParam.Content.ofString()`. Since the function is a lambda, it can use objects the application already has, whether this service, a database client or an API wrapper.

```java
BetaRunnableTool getWeather = BetaRunnableTool.of(
    GetWeather.class,
    input -> BetaToolResultBlockParam.Content.ofString(
        weatherService.currentWeather(input.location, input.unit)));
```

`GetWeather` is the input class with `location` and `unit` fields. A numeric answer, such as a stroke total, is first turned into text and then wrapped the same way: `ofString(String.valueOf(input.a + input.b))`.